`values.yaml`, `rendered.yaml`, and `docker-compose.yaml` explain why each extra Claude Enterprise MCP tunnel stack install needs a directory of its own. For Helm, working in a new directory lets the existing install keep its `values.yaml` and `rendered.yaml`. For Docker Compose, the deployment directory is the one that holds `docker-compose.yaml`, and it should carry the new install's name, such as `mcp-tunnel-3`, because Compose names a project after its directory.